**GitLab's path to adopting Claude**

GitLab began with Claude on the product side, integrating Anthropic's API to add Claude to its product offerings. From there the company steadily expanded its use of Claude across the organization. It then adopted Claude for Work, the Claude Enterprise plan, which brought AI capabilities to internal GitLab team members in a variety of functions, according to Anthropic's case study of the company.